Scheduled macroeconomic releases, along with recent publication or revision changes, can be reviewed in Claude with the FXMacroData plugin. One slash command handles both parts of that review, covering what is on the schedule as well as what has recently been published or revised. Among the six commands that FXMacroData provides, this review is the job of `/release-context`.